A QA tester opens a finance chat demo in the browser. The page loads normally, but each message she sends produces an error in the chat. She needs to know where to look.

For the copilot-kit-ag-ui quickstart in anthropics/claude-quickstarts, the place is the server logs on :8787. In development, `npm run dev` starts two servers: the Vite web app on :5173, which serves the page, and the Express server on :8787, which hosts the CopilotKit runtime and connects to the Claude Managed Agent. The Vite dev proxy forwards `/api/copilotkit` to the server on :8787. Chat errors in the browser alongside a healthy web server are therefore diagnosed from the logs of the :8787 server.